**Q: I've written my Zoom GraphQL query, but how do I actually send it from code and tell whether it failed?**

A request to the beta Zoom GraphQL API is an HTTP POST to `https://api.zoom.us/graphql` with a JSON body containing `query` and `variables`. The Zoom plugin, a partner-built plugin in Anthropic's knowledge-work-plugins repository, shows helpers in JavaScript (`fetch`) and Python (`requests.post`). Both parse the JSON response, raise an error with `errors[0].message` if the result contains `errors`, and otherwise return `data`. The Python version:

```python
import requests

def graphql_query(query, variables=None):
    response = requests.post(
        'https://api.zoom.us/graphql',
        headers={
            'Authorization': f'Bearer {access_token}',
            'Content-Type': 'application/json'
        },
        json={
            'query': query,
            'variables': variables or {}
        }
    )

    result = response.json()

    if 'errors' in result:
        raise Exception(result['errors'][0]['message'])

    return result['data']
```